**Q: We have no latency logs for our Claude API workload at all. What goes in the "today's speed" part of my report?**

Write "not measured yet". The current speed comes from logs when they exist, and otherwise it carries that marker. The gap gets filled by testing, since a timed run measures the current setup beside each change.

Readers also need to know what any figure rests on, so record the report's assumptions: the scope, which wait is being measured and at what percentile, the quality bar, the cost limit, the platform, and where and when the baseline was measured. That last item matters because latency varies with traffic load and time of day, so a baseline without its place and time is hard to interpret.